Devon, a freelance web developer, is building a quick prototype for a bookkeeping client who wants video consultations on her site. He wants the shortest frame markup that is a sensible starting point for a page running a Zoom meeting.

The "Web SDK Embedding" guide in the Zoom plugin, a partner-built Claude plugin in Anthropic's knowledge-work-plugins repository, gives this minimal iframe configuration for an embedded Zoom SDK page:

```html
<iframe
  src="https://your-zoom-app.com/meeting"
  allow="camera; microphone; display-capture"
  sandbox="allow-scripts allow-same-origin allow-forms"
></iframe>
```

The `allow` attribute lists three permissions: camera, microphone and display-capture. The `sandbox` attribute lists three flags: `allow-scripts`, `allow-same-origin` and `allow-forms`. Devon replaces the placeholder `src` with his own meeting page. If the camera or microphone is blocked later, the guide's troubleshooting advice is to check `allow`.